**Four trigger types for Claude Code plugin agents, compared**

"Agent Triggering: Best Practices" (triggering-examples.md) is a reference in the agent-development skill of the plugin-dev plugin, published in Anthropic's anthropics/claude-plugins-official repository on GitHub. Its subject is writing trigger descriptions that get an agent dispatched reliably. A scenario, in the guide's usage, is a named situation together with what the agent should do in it. The guide advises aiming for 2-4 scenarios that span four trigger types.

| Trigger type | Definition | The guide's example |
|---|---|---|
| Explicit request | The user directly asks for what the agent does. | The user asks for a security review of recent code. |
| Proactive triggering | The assistant invokes the agent without an explicit ask, after relevant work. | Having just written database access code, the assistant checks for SQL injection and other database-layer risks before declaring the task done. |
| Implicit request | The user implies need without naming the agent. | The user calls existing code confusing or hard to follow, which is treated as a request to refactor for readability. |
| Tool-usage pattern | The agent should follow a particular tool-use pattern. | After the assistant makes multiple edits to test files, the edited tests are verified against quality and coverage standards before work continues. |

The examples differ in what sets them off. The explicit and implicit cases begin with something the user says, either a direct ask or a complaint. The proactive and tool-usage cases begin with the assistant's own work, namely writing database code or editing test files.

All four types share one writing style. The guide wants the scenario body to describe what happens and what the agent should do in third-person prose, without quoted utterances. It rules out scenarios shaped like a transcript, with `user:` and `assistant:` lines, because that shape mixes turn markers into the agent file.